Quality Standards is the third and final group in the best practices summary of `marketplace-considerations.md`, the marketplace guidance in the plugin-dev plugin's command-development skill (repository anthropics/claude-plugins-official). It sets five standards for Claude Code slash commands that are distributed through marketplaces, given in this order: Complete, Tested, Secure, Performant and Ethical.